Install as app, a beta Claude Desktop feature, lets an installed artifact show a menu bar item on macOS or a system tray icon on Windows. An app with one of these keeps running after its window is closed. To stop it on macOS, quit it from the Dock, or press Cmd+Q while it's the active app. To stop it on Windows, select "Exit" in the menu of its tray icon.